**Q: On Windows with Git Bash, how do I keep a Bash deny rule in Claude Code without losing the PowerShell tool?**

A Bash deny rule normally turns the PowerShell tool off for the session on that setup. Either of two steps keeps it on.

One is to set `CLAUDE_CODE_USE_POWERSHELL_TOOL=1` in your environment or in a settings file's `env` block:

```json
{
  "env": {
    "CLAUDE_CODE_USE_POWERSHELL_TOOL": "1"
  }
}
```

The other is to add a scoped `PowerShell` permission rule to a settings file, such as a `PowerShell(git push *)` deny rule.

Be aware that the Bash rule doesn't restrict commands Claude runs in PowerShell. If you deny `Bash(git push *)` and only set the variable, that rule doesn't stop a push through PowerShell, which has its own permission rules.